Opening an exercise folder for the first time, a QA engineer named Bashir sees several files and isn't sure which one he may change. His instinct is to start with the script that launches everything.

That is the wrong file. In Anthropic's Agent SDK workshop (`anthropics/agent-sdk-workshop`), every breakout, meaning an exercise where you assemble an agent from pre-built tools and sub-agents, has the same layout:

```
{breakout}/
├── config.py
├── run.py
├── README.md
└── data/
```

`config.py` holds the component picks and system prompt, and it is the file that Bashir edits. `run.py` is the entry point and should not be touched. `README.md` gives the scenario, test prompts and what to try. `data/` contains the mock JSON that the tools read from. All breakouts also use the same shared framework in `_shared/`.